A long-running agent in Claude Managed Agents (beta) may outlast the GitHub token it was started with. The session can keep going, since the token on a mounted repository is rotatable in place. First find the resource `id`, either saved from the session creation response or fetched with `resources.list()`. Then, in the TypeScript SDK, pass that ID along with `session_id` and the new `authorization_token` to the update method:

```ts
await client.beta.sessions.resources.update(resource_id, {
  session_id,
  authorization_token,
});
```

The method is `client.beta.sessions.resources.update`, and it does not alter which repositories are attached.